# Troubleshooting: An Error Message With No Obvious Source

**Situation:** Running your project's tests produces an error, and you want Claude Code to help find the cause and fix it.

**What to tell Claude Code:** Supply three pieces of information with the report. Give the command that reproduces the problem and yields a stack trace. Describe any steps needed to trigger the error. State whether the failure is consistent or intermittent.

**Fixing it:** The bug-fixing workflow in Claude Code has three steps, and recommendations come before any edit. Begin by sharing the error:

```text
I'm seeing an error when I run npm test
```

Next, ask for possible fixes:

```text
suggest a few ways to fix the @ts-ignore in user.ts
```

Finally, have Claude apply one of the suggestions:

```text
update user.ts to add the null check you suggested
```

The command `npm test` and the file `user.ts` are examples, so substitute your own.

**If you don't know where the affected feature lives:** Suppose the failing behavior involves login and the code is new to you. Claude Code's recipe for locating code applies here. Ask for the files first with "find the files that handle user authentication". Continue with "how do these authentication files work together?" to learn how the components interact, and then request the execution flow with "trace the login process from front-end to database". These requests work better when they are specific about what you want to find and when they use the project's own domain language. Once you know where the code is, continue with the three bug-fixing steps above.